The IP allowlist Admin API (beta) for Claude applies the allowlist to its own callers: while the allowlist is on, requests must be sent from an address that is on the list. An IPv4 range does not cover IPv6 traffic, nor the reverse, because each address family needs its own range. A list that admits both holds entries such as `203.0.113.0/24` for IPv4 and `2001:db8::/48` for IPv6.